**Replacing a hand-rolled HTTP call with the client you already have**

A museum audio-guide project needs to hit a Claude API path that isn't documented, so the typed client has no method for it. A contributor wrote a separate raw HTTP request with a small retry loop of its own, and now two pieces of networking code need upkeep.

The Anthropic TypeScript SDK (`@anthropic-ai/sdk`) is typed for the documented API, but it can also reach undocumented endpoints. The client has methods named after HTTP verbs, including `client.get` and `client.post`:

```typescript
const client = new Anthropic();

await client.post("/some/path", {
  body: { some_prop: "foo" },
  query: { some_query_arg: "bar" }
});
```

The path and values here are placeholders. `body` carries the request body and `query` the query arguments. Options set on the client, such as retries, are respected on these requests, which makes the home-made loop unnecessary.